Skills and memory stores remain in Anthropic's storage when a Claude Managed Agents session uses a self-hosted sandbox, the environment type (`self_hosted`) in which tools run in a container you control. For each session, the agent's skills and the contents of any attached memory stores are copied into your sandbox. Changes made to memory during the session sync back to Anthropic.